**Background loading of bootstrap skills in Claude for M365**

The load of updated skills from the bootstrap endpoint's `skills` array runs in the background in Claude for M365 (the Claude Office add-ins on third-party platform deployments), and a chat never waits for it. A message sent before the load ends goes without the new skill; one sent afterward has it. All skills of a load become available together when the last download ends, and an open skills list then shows the new skill. If the call fails or takes over 10 seconds, the add-in keeps the skills it has.